Personal reminders catch expiries on a Claude Enterprise MCP tunnel that claude.ai won't flag in time. A server certificate can run out unannounced, one install's connect token or certificate authority (CA) can lapse quietly while a different install holds a longer-lived one, and the deadline for replacing a CA under **Your own CA** falls more than 90 days before expiry. All three cases slip past the tunnel page's 30-day warning, which responds only to the last valid connect token or CA.